A document written for people, such as an invoice, mixes its customer name, date and total into ordinary lines of text, while code needs each value in a named field. On the Claude API the developer solves this by writing a JSON schema for those fields and sending it along with the text. With a supported model, for instance `claude-sonnet-5-6`, the response conforms to the schema. This stable feature goes by the name structured outputs.